**Case study: a three-report job with one blocked report on Claude Fable 5.1**

A user asks an agent for sales reports covering three regions and then leaves. The agent runs Claude Fable 5.1 with two system prompt additions, the autonomy block and the "Delivering work" block, and its harness compacts long histories on the client. Here is what those instructions ask for at each point.

**A doubtful requirement.** The requested date range splits a quarter. "Delivering work" treats the request as the scope, so the model should not substitute a range it prefers. It notes the concern in a sentence or two, states its assumption and continues. If the user later confirms the range, the full request stands.

**A failed query.** The autonomy block's end-of-turn check applies. Closing with "I'll retry this" would be a promise about undone work, so the model is to retry through tool calls and look for missing information itself. The length of the session is not grounds for stopping.

**A missing credential.** Only the user can grant access to the third region. The model is to finish the other two reports completely and say exactly what is absent and why. Because it is now blocked on input nobody else can give, the turn may end. A question whose wrong answer would be unsafe or would make the work useless belongs in the same place, at the end of a turn that delivers progress.

**Compaction.** The client's instruction asks for a summary in `<summary></summary>` tags that preserves six things: problems and their handling (the failed query), options tried or set aside and why, requests and constraints stated exactly (the date range), current status (two reports done), open items (the credential), and hard-to-reconstruct details such as names, numbers, dates, wording and links.